A cautious engineering manager at an insurance software firm let developers try AI on side projects but barred it from anything shipped to customers. A team lead asked whether that rule was still typical.

According to Anthropic's 2026 State of AI Agents Report, it was not. The report found that more than 9 in 10 organizations used AI to assist with coding. It also found that 86% had moved beyond experimentation and were deploying AI coding agents for production code. Enterprises led adoption at 91%, compared with 83% for small and mid-sized businesses. The report concludes that AI coding agents have moved from experimental to mainstream, with most organizations already deploying them in production environments.